**We operate several self-hosted Claude Managed Agents installs on different backends. I need a checklist for adopting a model released after our server version. What goes on it?**

Organize the checklist by each install's `inference.provider` value, the setting that decides where model calls go:

- **`anthropic` (the Claude API) or `bedrock` (Amazon Bedrock):** Usually there's nothing to do, because the server finds the model in the provider's model list.
- **`vertex` (Claude Models on Google Cloud, Google managed) or `foundry` (Microsoft Foundry):** Add the model to `model_id_overrides`. If the account uses the Claude API ID, map that ID to itself.
- **`gateway` (a model gateway that you run):** Add the model to `model_map`, as for every other model.

End the checklist with a restart of the servers on every install where you changed a setting.